An integration that changes a Zoom Mail mailbox's vacation response should look to the OAuth scope `email:update:setting_vacation`, while one that only retrieves the current setting is matched to `email:read:setting_vacation`. An `:admin` variant is given for each of them. These two scopes make up the whole Settings table for Zoom Mail in `skills/oauth/references/granular-scopes.md`, the granular scopes reference of the Zoom plugin in Anthropic's knowledge-work-plugins repository.